`Tool execution was interrupted by a crash. Please retry.` is a message that can follow a click on Allow when a `bash` command has been left awaiting approval for several minutes. In Claude Managed Agents the pending approval has no time limit, while the sandbox can go cold in the meantime. What follows is a retry: the agent issues the command again, a new approval gate appears, and the now-warm sandbox executes it, with the failure displayed in red above. The assistant-ui quickstart's setup guide describes this as expected and as the recovery path working.